A bicycle company's founder is angry about a lookalike product and wants a demand letter out tonight. His counsel shows him a draft with a question flagged for review, and he asks why the tool didn't just assume they were right.

The draft came from `/ip-legal:cease-desist`, a skill in the ip-legal plugin of Anthropic's claude-for-legal repository that drafts and triages cease-and-desist (C&D) letters. The skill gives its reason in one sentence: "Sending a C&D on an assumption is a one-way door; surfacing doubt is a two-way door." A one-way door cannot be walked back through, while a two-way door can. For that reason, when it is uncertain whether there is infringement or whether sending is safe, the skill tells Claude to flag the point for attorney review, show the factors on both sides, and note the uncertainty.